**Byte comparison rules out a sanitized copy**

On Claude Fable 5.1 and the other models with preserved thinking, the Claude API checks that the conversation before a replayed `thinking` block matches the one that produced it. Since the comparison works on bytes, a recording with names or passages blanked out no longer measures what production traffic does. Only the untouched end-user conversation works as evidence, and that recording is the request capture. Treat it as user data: store it away from the repo or have version control ignore it, keep it out of every commit, and remove it after finishing.